**On-call tonight, and the Compliance API can't find a `claude_gen_file_...` ID. Where do I start?**

Start with the chat that the ID came from. The same procedure covers tool-generated files (`claude_gen_file_...`) and artifact versions (`claude_artifact_version_...`). Look the chat up with Get chat messages, then take the first step that matches:

1. If the chat's `deleted_at` is populated, or a `claude_chat_deleted` activity names the chat, the content is gone. Remove the ID from your queue.
2. If the lookup itself returns 404, treat it as a chat-not-found error. A chat deleted by your organization's retention policy leaves no `claude_chat_deleted` activity.
3. If the chat isn't deleted, check the ID against the `generated_files` and `artifacts` arrays on its messages. A file that is no longer listed might have been deleted on its own.